**Getting a cold read without losing the conversation**

Priya, a novelist, has discussed her manuscript with Claude for months. She now wants a reaction to her synopsis from a reader who knows nothing about the plot, and she wants to reread that reaction next week.

The fit is turning memory off for a single chat, available on the web, Claude Desktop and the latest version of Claude Mobile. Memory, the context Claude carries between conversations, stays on for her account. In that one chat, Claude doesn't use what it remembers about her, doesn't search her past chats, and saves nothing to memory. She switches off "Memory" in the "+" menu before sending the first message.

An incognito chat would not suit her, because it isn't saved to chat history. A chat with memory off stays in her history, and Claude can still find it when searching past chats from her other conversations.